**Q: I rewrote the system prompt in `setup/agent-config.ts` for the Chat SDK × Claude Managed Agents quickstart. To apply it I re-run `npm run setup`, yes?**

No. Re-running `npm run setup` for this would create a duplicate agent. Use the update script instead:

```bash
npm run update-agent
```

It pushes the new name, model and system prompt onto the existing agent as a new version, through `agents.update`. Sessions that are already running keep the version they were pinned to, while new chats use the latest version. To see your changed prompt in action, open a new chat rather than continuing an old one.